The `incident-investigate` skill in Anthropic's claude-tag-oncall plugin comes with investigation checklists that include generic guidance on severity. The checklists tell Claude to use the team's own severity levels, in the team's words, as stored in the oncall memory (the shared notes holding each team's oncall context). Those levels take precedence over the generic guidance, which exists only for two cases: reasoning towards a guess when the oncall memory is silent, or arguing for a particular level.